`send_email`, defined as a dedicated tool in a Claude API agent, is simple to place behind user confirmation. The harness, meaning the developer's code that handles tool calls, receives a hook specific to that action along with typed arguments, and it can ask the user before running the call. An action issued through the bash tool offers far less to work with:

```
bash -c "curl -X POST ..."
```

Here the harness has only a command string, which makes gating hard.